An app integration is the Claude Console registration that enables App Attest authentication for the beta Claude for Foundation Models Swift package. Setup needs an Apple Developer Team ID and the admin role in the Console organization. In Xcode, add the **App Attest** capability to the app target under **Signing & Capabilities**. Then, at `platform.claude.com/keys/app-integrations`, click **Create app integration** and provide a name, the workspace to bill, the Team ID, and one or more bundle IDs (up to 32). Copy the client ID (`clid_...`) from the **Overview** tab and pass it to `.appAttest(clientID:)`.